**Create app integration** is the Claude Console button that registers an app for App Attest authentication with Claude for Foundation Models, the beta Swift package. It sits at `platform.claude.com/keys/app-integrations`, and setup requires the admin role in your organization. The form asks for a name, the workspace to bill, your Apple Developer Team ID, and one or more bundle IDs, up to 32. You can't change the workspace afterward, and App Attest doesn't work in a workspace that has Anthropic Human Review turned off.